**The team's rules are missing from the slim checkout**

Ravi trimmed his Claude Code worktrees down to `packages/api`. Inside a new one he finds `package.json` and the lock file, though he never listed them, but the rules his team keeps in `.claude/rules/` are gone.

This follows from how `worktree.sparsePaths` works. The setting, which limits what a git worktree checks out, takes directories and not individual files. Root-level files like `package.json`, `tsconfig.base.json`, and lock files are always checked out beside the listed directories. Root-level directories are not, and `.claude` is one of them.

To have the repository root's `.claude/settings.json` and `.claude/rules/` available inside the worktree, Ravi adds the directory to the list:

```json .claude/settings.json
{
  "worktree": {
    "sparsePaths": [".claude", "packages/api"]
  }
}
```

He lists `.claude` itself rather than the settings file within it.